Anthropic's plugin directory takes its plugins from a GitHub repository. A plugin is a package of skills, commands, and connectors. When you make one with Create with Claude in claude.ai or the Claude desktop app, it is saved to your own account and does not sit in any repository. The directory has nothing to read in that case, so the plugin can't be submitted in the form it has on your account. It remains a personal plugin, which Team and Enterprise plans let you share inside your organization, and it is not a directory listing.